**One of our tools takes a long document as input, and we'd like to start handling it before Claude has finished writing it. Possible? Any catch?**

Yes, with Fine-grained Tool Streaming in the Claude API, which streams tool inputs as they are written. The catch is on the parsing side. Your code must handle JSON that is only partial, and also JSON that is invalid, so logic that expects a complete and valid object at every step needs to change. Decide up front what your app does in each of those two cases. Check the feature's availability for your setup too, since the Fine-grained Tool Streaming documentation covers availability along with how to handle invalid or partial JSON.